**Checks to apply when editing a CLAUDE.md file**

Before a change goes into a CLAUDE.md file, an editor can ask whether it would help a new Claude session understand the project. The edit should also name real commands and genuine file paths from that project, be checked against the codebase itself, and keep each concept to a single line where that is possible. These four checks are called be useful, be specific, be current and be brief, and they form the Update Principles in `templates.md`, a reference file of the claude-md-improver skill from the claude-md-management plugin in anthropics/claude-plugins-official.